**Q: I assumed a Python MCP tool can only talk to the client through its return value. Is that right?**

No, a tool can also communicate with the client while it is still executing. In the Python SDK for the Model Context Protocol (MCP), logging and progress notifications travel through the `Context` argument, which is automatically provided to tool functions. You declare a `context: Context` parameter on the function, and the object that arrives there has methods for sending messages back to the client mid-run.

The two key methods are `context.info()`, which sends a log message, and `context.report_progress()`, which sends a current value and a total value. The return value still carries the final result of the tool, and the context object carries the updates along the way.